`salmon.merged.gene_counts.tsv` and `salmon.merged.gene_tpm.tsv` are named as the key outputs of nf-core/rnaseq in the version 3.22.2 reference of the nextflow-development skill, part of Anthropic's Bio-Research plugin. The first file holds raw counts and serves as the input for DESeq2 or edgeR. The second holds normalized expression in the form of TPM values. Both are written to the `star_salmon/` folder of the results directory.